**Getting a pairing code for Claude Tag from Slack**

Linking a Slack workspace to a Claude organization takes a one-time code, visible only to the person who asked for it. Getting one requires the Claude app, which a Slack workspace admin installs from the Slack Marketplace. Pick a guest-free channel that belongs to this workspace alone, since Claude Tag may decline to answer where guests are present. Run `/invite @Claude` there, and then post a fresh message containing nothing except `@Claude connect`.